"Night one stayed quiet, so does anyone ever hear that this sign-off is due for review?" asks a developer at a karaoke app studio, two days into a new security comparison job.

Someone does, on the second run. Take `oauth_conditional_access` in the Claude Compliance API's daily Security posture check. On run 1, nothing is stored from the Activity Feed, and the Security posture endpoint shows an `attestation` with `state` `review_due`. That is row 10 of the decision table, and a first run stores a placeholder, a stand-in for the missing activity, with no review.

On run 2 the response is unchanged. The placeholder is read as an `attested` activity at that `attested_at`, so the times are equal and the control fits row 5, Expected: the attestation is not in effect. Act once on `review_due`, without waiting for an activity. A return to `in_force` resets this.